A law firm runs Claude Enterprise, and its records developer gets a ticket: a partner deleted a chat in claude.ai last week and wants it back. The developer plans to pull it through the Compliance API, which retrieves an organization's activity records and content.

That request can't be met. The Compliance API cannot recover four kinds of content: chat content that users deleted in claude.ai, content deleted through the Compliance API itself, deleted remote sessions (sessions that ran in the cloud), and content that the organization's retention policy removed.

Anything the firm wants to keep has to be exported before deletion happens. The developer can read chats, messages, and files through the chat, message, and file endpoints, using a Compliance Access Key that carries `read:compliance_user_data`, and store the copies in the firm's own archive.